**Q: I've got a baseline score for my Claude prompt. If I tweak the wording, can I just spot-check the one question that scored badly?**

The workflow calls for a full rerun. Step 5 of the prompt evaluation workflow in the Claude Academy course on Claude with Amazon Bedrock is to change the prompt once a baseline score exists and then run the revised prompt through the entire evaluation pipeline again. Every test input goes to Claude, the grader scores each response, and you average the scores.

One change to try is adding more specific instructions, like the last line of this Python template:

```python
prompt = f"""
Please answer the user's question:

{question}

Answer the question with ample detail
"""
```

Compare the new score with the baseline to see which version performs better.